**Q: My rule of thumb is that 1M tokens equals about 750k words on Claude. Still good?**

Only for earlier models. The tokenizer, which splits text into tokens, changed with Claude Opus 4.7. On that current tokenizer, 1M tokens comes to roughly 555k words, or about 2.5M Unicode characters. Models that came before it fit about 750k words into 1M tokens, which matches your figure. Two Claude models can both list a 1M-token context window and still hold different amounts of text. A 700k-word collection is within the rough estimate for models before the current tokenizer but well above the 555k-word estimate for models that use it.